**Questions and Answers About Asana on the Claude Marketplace**

**What does an AI agent in Asana know when it starts?**
It starts with the team's goals, projects, and history, according to Asana's Claude Marketplace listing. The listing attributes this to the Asana Work Graph, which it says everything in Asana runs on.

**How does a person using Asana find out what to deal with next?**
That is the job of Asana Dash. This feature surfaces priorities so that users know what needs their attention next.

**Does Asana Dash look only at tasks?**
No. Tasks are one of four areas that it covers. The other three are meetings, emails, and conversations.

**How do the Work Graph and Dash differ?**
The listing presents the Work Graph as the foundation for all of Asana and as the reason agents begin with a team's context. It presents Dash as one of the things a user can work with, aimed at showing a person their priorities.

**Can Asana be bought through the Claude Marketplace?**
Yes. Asana is available there, and its listing includes a "Request to buy" option.

**Can an existing Anthropic commitment go toward Asana?**
Yes. If an organization already has an Anthropic commitment, it can apply that commitment to Asana through the Claude Marketplace.

**What is the next step for an interested organization?**
The listing directs buyers to contact the team, in order to find the right path for their organization.